`--new-deal` is a flag of the cold-start-interview skill in the corporate-legal plugin of Anthropic's claude-for-legal repository. It applies to the M&A module only, not to Board & Secretary, Public Company or Entity Management. Run when a live deal starts, it triggers a lighter interview confined to deal-specific context. The house approach, meaning the standing positions captured in the plugin config during the main interview, stays as it was set.

```
/corporate-legal:cold-start-interview --new-deal
```